**Q: Once the ip-legal setup interview writes my practice profile, am I stuck with whatever I said on day one?**

No. The cold-start-interview skill in the ip-legal plugin, part of Anthropic's claude-for-legal GitHub repository, tells Claude to close with a note titled "Your practice profile learns." once the practice profile is written. The practice profile is the document where the interview records how your IP practice works.

The note says the profile gets better as you use the plugins. It also offers a way to read disappointing results: when a skill's output feels off, that is usually a position to tune. According to the note, the output will tell you which position it is, so you know what part of the profile to adjust.